Who or what removed a chat decides how Anthropic's Compliance API responds to its ID. If a person deleted it in claude.ai, the read succeeds and shows a value in `deleted_at`, though the message content is no longer there. If an earlier Compliance API call or the retention policy removed it, the chat was hard-deleted, and the read returns a 404 `not_found_error` with the message `Chat conversation not found`.